Two kinds of quotation errors keep reaching a think-tank editor from her drafting agent. Some quotes are slightly reworded. Others are word-perfect but have little to do with the sentence they are attached to.

A rubric for Outcomes in Claude Managed Agents (beta `managed-agents-2026-04-01`) can have the grader agent test for both. The Claude Cookbook rubric checks each quote twice after fetching the cited page:

```
b. VERBATIM: Search the fetched page for the quoted string. Mark QUOTE_MATCH if the exact string appears (treat curly vs straight quotes as equivalent); NOT_FOUND otherwise.
c. SUPPORTS CLAIM: Mark SUPPORTS_CLAIM if the quoted passage actually backs the claim it's cited on in the brief; UNSUPPORTED if it's tangential, contradicts the claim, or is just a general statement of fact.
```

Check b catches her reworded quotes and check c catches the irrelevant ones. The Cookbook's writer is told to give each citation a short verbatim quote, which gives the grader something concrete to search for.